**Security posture daily check: what it is and who needs it**

In the Compliance API, the Security posture daily check is a once-a-day comparison. On one side are the attestation activities held in your security information and event management (SIEM) store, and on the other are the current results from the Security posture endpoint. It exists because neither side is complete: Activity Feed delivery can lag, and the endpoint retains no past results. The comparison reveals what the SIEM store is missing. Integrations that report only current results can skip it.